Unleash Feature Flags is a plugin listed in the Claude marketplace. It brings Unleash feature management to Claude Code through skills that cover the full lifecycle of a feature flag. According to the listing, that lifecycle has these parts: evaluating risk, creating and wrapping flags, planning rollouts, cleaning up stale flags, and migrating flags from GitLab. A bundled Unleash MCP server backs the skills.